At a freight company, an internal dashboard shows when drivers' and dispatchers' Claude access was cut off after a lost phone. One scripted attempt failed midway, and the developer cannot find any trace of it in the audit log export that owners download in claude.ai.

That absence is expected. In a Claude Enterprise organization, an Admin API request that signs a member out everywhere (in beta) reaches the audit log only when it completes. If the organization has the Compliance API, its Activity Feed is the better source for this dashboard. A completed sign-out appears there as `org_user_trusted_devices_revoked`, with counts of the trusted devices and sessions that the request ended. A request that stops partway also appears in the Activity Feed, with `completed` set to `false`. The dashboard can display the counts and flag entries where `completed` is `false`.